The nightly job that translates a game studio's dialogue lines in bulk has stopped: Claude Platform won't accept new submissions, although nobody touched the code.

The organization's data settings are worth checking. The Batch API (`/v1/messages/batches`) refuses new batches for some organizations in two cases: when they are under EFS ZDR, the beta zero data retention arrangement of Enterprise Frontier Safeguards, or when Anthropic Human Review is turned off. The refusal affects some such organizations, not all of them.

Batch processing requires asynchronous storage and retains data for 29 days, and it is eligible for neither zero data retention (Legacy or EFS) nor HIPAA readiness. If either condition applies to the studio, the lines can be sent as standard Messages API calls to `/v1/messages`, which are eligible for both arrangements.